**Can a team edit its Claude Tag channel instructions in claude.ai without Terraform overwriting them each time?**

Yes. Add the setting to `ignore_changes` in the `lifecycle` block of the channel or workspace resource:

```hcl
lifecycle {
  ignore_changes = [settings.instructions]
}
```

Without this, the Anthropic Terraform provider's next apply reverts changes to `instructions` made in claude.ai or Slack.

One limit matters when you adopt an existing channel or workspace: `ignore_changes` has no effect on the first apply, which still clears a setting that you leave out. To see and keep the stored instructions, import the channel or workspace before applying. The Claude Tag API is in beta and available to Claude Enterprise organizations only.